`notifications/cancelled` is the notification a client MUST send to cancel an in-flight request over the Model Context Protocol (MCP) stdio transport, specification version 2026-07-28. It references the ID of the request being cancelled. The explicit notification is needed because stdio is a single shared bidirectional channel with no per-request stream to close. The server SHOULD stop work on the request as soon as practical and MUST NOT send any further messages for it.